Leila, who maintains a library's inventory dashboard, told the model plainly to return only a query with no formatting. She plans to pass the reply straight to SQLite and wonders whether that instruction is enough.

It is safer to clean the reply as well. The Claude Cookbook notebook "How to make SQL queries with Claude" tells `claude-opus-5-5` "Do not wrap it in a code block," yet it allows for the model adding a Markdown code fence anyway. A code fence is the set of triple backticks, optionally labeled `sql`, that marks a code block. The notebook's Python code strips it before execution:

````python
sql.removeprefix("```sql").removeprefix("```").removesuffix("```").strip()
````

Here `sql` is the text Claude returned. The chain removes an opening fence labeled `sql`, then an unlabeled opening fence, then the closing fence, and finally leftover whitespace. Leila can hand the result to `cursor.execute`.